It is Thursday afternoon, and Ifeoma, a grant writer on a Claude Team plan, has a deadline on Friday. She needs to know two things: how much room is left right now, and when her allowance for the week starts over.

Both answers are in Settings > Usage, available on Pro, Max, Ultra, Team and seat-based Enterprise plans. The Plan usage limits section at the top of the page shows progress toward the session limit and the weekly limits. Current session shows how much of the plan's five-hour session limit has been used so far, plus the time remaining in the session. Weekly limits shows when the weekly usage limit resets, for all models, and for Fable if the plan includes it. Verified accounts on the Ultra plan won't see a five-hour session limit.